**Q: I always assumed Claude Code skills were just slash commands that run a procedure. Could I use one simply to hold our API style guide, with nothing to "run"?**

Yes. Running a procedure is only one of the two kinds of skill. A skill in Claude Code is a markdown file of knowledge, workflows, or instructions, and it can be either a reference skill or an action skill.

A reference skill supplies knowledge that Claude uses throughout your session, and an API style guide is exactly that case. An action skill tells Claude to do something specific, such as `/deploy`, which runs your deployment workflow. Your style guide belongs in a reference skill, while the command-style procedures you had in mind are action skills.